**Why the comment button behaves differently in Claude Docs**

Pressing the header's comment button in the artifact panel gives different results by template. With a document from Claude Docs open, it toggles the list of all comments, and writing a new comment takes a shortcut specific to docs. With a Claude Slides deck or a Claude Design design open, the button instead moves focus into the artifact so that you can Tab to a target and press Return (Enter on Windows) to comment on it. That second behavior, limited to decks and designs, is comment mode.